The cut order in the S&P Global tear-sheet skill's Corporate Development (Corp Dev) template applies when content exceeds 2 pages, with each step completed before the next:

1. Omit the Ownership Snapshot entirely.
2. Reduce Customer Analysis prose under Revenue Mix to 2 sentences max.
3. Cut the Valuation Context interpretive paragraph, keeping the peer comp table.
4. In Precedent Transactions, keep the "not available" note, removing it if space-critical.
5. Cut Capital Structure prose, keeping the table.
6. Compress each Strategic Fit Analysis bullet to 2-3 sentences max, without removing that section.